**Q: Our replacement project slipped a quarter. Could the MCP tunnel with the "This is a beta tunnel" banner hit some expiry while we wait?**

Its server certificate can. On a Claude Enterprise tunnel with that banner, the server certificate expires after 90 days, so a delay of that length runs up against the certificate's lifetime. A research preview tunnel in claude.ai keeps working, but you need to check that certificate renewal runs on the old install, whether it's deployed with Helm or with Docker Compose. Keep confirming that until the tunnel is replaced. Leave the old install's chart unchanged during the wait as well, because this tunnel can't be upgraded in place.